Orders reach a small print shop's quoting tool in bursts, often with forty quiet minutes between them. Each quote sends Claude the same long price list as a cached system prompt. To stop the cached copy from lapsing, the developer considered a timer that fires dummy requests.

Prompt caching on the Claude API offers a 1-hour TTL (time to live, meaning how long the cached entry lasts), which spans gaps of that size. In the Anthropic Ruby SDK it is requested by adding `ttl: "1h"` to the cache marker, giving `cache_control: { type: "ephemeral", ttl: "1h" }`. For a system prompt, the marker sits on the last block of `system_:`.

```ruby
message = client.messages.create(
  model: :"claude-opus-5-6",
  max_tokens: 16000,
  system_: [
    { type: "text", text: price_list, cache_control: { type: "ephemeral", ttl: "1h" } }
  ],
  messages: [{ role: "user", content: "Quote 200 folded brochures" }]
)
```